Not every result of a Claude Message Batch is a success, since a result can also be errored, canceled or expired. Python code that gathers answers therefore filters on the type before touching the message. For each success, it takes `result.result.message`, picks the first text block with `next()`, falls back to `""`, and saves the string by `custom_id`. The iterator feeding this pattern is `client.messages.batches.results(batch.id)`.

```python
results = {}
for result in client.messages.batches.results(batch.id):
    if result.result.type != "succeeded":
        continue
    msg = result.result.message
    results[result.custom_id] = next((b.text for b in msg.content if b.type == "text"), "")
```